**My Zoom Meeting SDK app on Windows calls `SDKAuth`, gets no error, and then just sits there. The authentication callback never arrives. What am I missing?**

Check for a Windows message loop. The partner-built Zoom plugin's Windows Meeting SDK skill, in Anthropic's knowledge-work-plugins repository, marks this as critical: SDK callbacks, including the authentication callback after `SDKAuth`, will not fire without one. Its example runs until `done` is set, drains pending messages, and sleeps 100 milliseconds on each pass:

```cpp
while (!done) {
    MSG msg;
    while (PeekMessage(&msg, NULL, 0, 0, PM_REMOVE)) {
        TranslateMessage(&msg);
        DispatchMessage(&msg);
    }
    std::this_thread::sleep_for(std::chrono::milliseconds(100));
}
```